**The Memory option in the + menu**

The **+** menu in the message box of a new task in Claude Desktop on third-party (3P) contains a **Memory** control. A user who turns it off gets a task in which Claude doesn't use its saved notes about the user and doesn't update them. This control is available where sessions run on the device. New chats offer the same option in Claude Desktop 20.3155.0 or later.